**Zoom MCP and the Zoom REST API: a division of labor**

The Zoom plugin is a Claude plugin for planning, building and debugging Zoom integrations. It sits in the `partner-built` folder of Anthropic's knowledge-work-plugins repository on GitHub. Its zoom-mcp skill covers Zoom MCP, the set of tools Claude reaches through Zoom's MCP (Model Context Protocol) servers, and one of the skill's example files, `meeting-lifecycle.md`, is titled "Meeting Lifecycle — Use REST for CRUD". CRUD stands for create, read, update and delete.

That file opens with a limit. The current Zoom MCP surface, it states, does not expose deterministic tools for creating, updating, listing or deleting meetings. A routing rule follows from the gap: when a user needs meeting lifecycle management, Claude is told to go to the plugin's REST API skill, found at `rest-api/SKILL.md` and also called zoom-rest-api.

Zoom MCP still has a defined role. The skill names four jobs that suit it: semantic search across meetings, retrieval of meeting-linked assets, recording-resource retrieval, and Zoom Docs creation from Markdown. The last of these creates something, but what it creates is a document and not a meeting.

Four other jobs are assigned to the Zoom REST API. Creating a meeting is one. Rescheduling or updating a meeting is another. The remaining two are listing scheduled meetings deterministically and deleting a meeting or occurrence.

The two lists come closest at search and listing. Semantic search across meetings belongs to Zoom MCP in the skill's scheme, while a deterministic list of scheduled meetings belongs to REST.